**Message Batch deletion on Google Cloud (Anthropic managed)**

*Using Claude on Google Cloud, the Anthropic managed setup. How do I delete a completed batch, and where do my project and workspace go?*

Both go in the URL path, and the bearer token comes from your gcloud application-default credentials:

```bash
curl https://claude.googleapis.com/v1/projects/$ANTHROPIC_GOOGLE_CLOUD_PROJECT/locations/global/workspaces/$ANTHROPIC_GOOGLE_CLOUD_WORKSPACE_ID/invoke/v1/messages/batches/$MESSAGE_BATCH_ID \
    -X DELETE \
    -H 'anthropic-version: 2026-10-21' \
    -H "Authorization: Bearer $(gcloud auth application-default print-access-token)"
```

The project follows `projects/`, the workspace ID follows `workspaces/`, and the location segment is `global`. After `/invoke` comes the Message Batches path, ending in the batch ID. Deletion applies only to a Message Batch that has finished processing; an in-progress batch needs to be canceled beforehand.